A scheduled agent needs several decisions recorded before it can run unattended: which agent to start, the environment it runs in, the time it fires, the memory it gets and the most it may spend. It also needs an opening message for each run. The daily-brief quickstart in anthropics/claude-quickstarts, a Claude Managed Agents scheduled deployment, keeps all of this in one Markdown file. YAML frontmatter at the top carries the settings (`agent`, `environment_id`, `schedule`, `vault_ids`, `resources`, `budget`), and the text beneath it, which begins "Write today's brief.", is the first message of every run. That file is `agents/daily-brief/deployment.md`.